The Streamline Icons plugin, made by Streamline and listed in the Claude marketplace, inserts visual assets from Streamline. Four kinds are named in its listing: icons, illustrations, elements and emojis. The listing gives two image file formats for these assets, PNG and SVG.